The tres-asset-balance-validation skill in the TRES Finance plugin for Claude Code ends its comparison of TRES and DeBank balances by creating two outputs. One is an interactive, dark-themed HTML file with filter buttons, collapsible wallet cards and a dedicated DeFi Positions section for each wallet. The other is a PDF report in landscape A4, built with reportlab, with all wallet tables expanded. Both files are saved to the outputs directory.